A ticket at a survey-analysis company says to switch a market-research agency back to standard routing tonight and have the account manager mention it at next month's review. The order is backwards. The agency is an end customer that Anthropic approved, after a direct application, for zero data retention (ZDR) on Covered Models, and its Claude API requests currently run through the vendor's workspace with ZDR. The vendor has decided to stop offering ZDR to this client.

Ending it takes two steps in a set sequence. The vendor notifies the agency first. After that, it moves the agency's requests to the workspace with 30-day retention, the one that serves all end customers who aren't getting ZDR. The ticket should hold the routing change until the account manager has told the agency.